An accounting-automation platform has created a user profile for a manufacturer that must apply to Anthropic directly. The manufacturer's IT lead writes to ask how to start, and the platform's developer is about to draft homemade instructions.

Claude Platform already has them. For a customer who applies to Anthropic for Enterprise Frontier Safeguards (EFS), the platform sends the customer the "Apply from a vendor's link" instructions. Then, when the customer is ready, the platform creates an enrollment link for the user profile that covers the customer's internal use.

There is one exception: if the manufacturer says it has already linked the user profile for its internal use, the platform skips creating the link. For a non-promptable offering, the platform checks which customers it can serve with EFS before sending any links.